**Q: I assume launch-your-agent runs all my test cases after every tweak and I wait for the results?**

No on both counts. Anthropic's launch-your-agent skill for Claude Code launches v0 on eval case 1 and holds the other cases back. Once an agent version passes, Claude fires the held-back cases against that winning version with `run-evals.sh`. The script creates one Claude Managed Agents session per case, kicks it off, and collects the `outcome_evaluations[]` verdicts and usage into `evals/results-<agent-version>.json`. These runs go out as parallel background tasks, so the conversation with you continues while they execute.